Dele administers his university lab's GitLab instance. A researcher asks where the Claude pipeline job is supposed to get the token that proves its identity to Google Cloud, and whether someone has to generate one by hand.

Nobody does. With Claude Code for GitLab CI/CD, a beta integration that GitLab maintains, the job for Google Cloud's Agent Platform declares an `id_tokens:` block. GitLab mints the job's OIDC token from that block and hands it to the job as `GITLAB_OIDC_TOKEN`:

```yaml
id_tokens:
  GITLAB_OIDC_TOKEN:
    aud: https://gitlab.example.com
```

The part Dele must edit is `aud`, the audience. It has to be the audience value that was configured on the Workload Identity Pool provider in Google Cloud, for example the URL of the GitLab instance. He looks up what the provider was given and replaces `https://gitlab.example.com` with it.